**I ran `/simplify` in Claude Code before merging, so my change has been checked for bugs, right?**

No. `/simplify` does not look for correctness bugs; `/code-review` is the command that finds those.

What the `/simplify` skill does is cleanup. It examines your changed code for opportunities to tidy it and applies the fixes itself. Four review agents work in parallel, covering reuse of helpers that already exist, simplification, efficiency, and whether the change sits at the right level of abstraction. To aim it at something specific, use `/simplify [target]` with a path or a PR reference. For bug coverage before your merge, run `/code-review` as well.